# How to Draft SKILL.md from Anthropic's Recommended Template

SKILL.md is the required main file of a skill for Claude. Anthropic's "The Complete Guide to Building Skills for Claude" places the actual instructions after the YAML frontmatter and has them written in Markdown. It supplies the template below, which you adapt by replacing the bracketed parts with your own content.

````markdown
---
name: your-skill
description: [...]
---

# Your Skill Name

## Instructions

### Step 1: [First Major Step]
Clear explanation of what happens.

Example:
```bash
python scripts/fetch_data.py --project-id PROJECT_ID
```
Expected output: [describe what success looks like]

(Add more steps as needed)

## Examples

### Example 1: [common scenario]
User says: "Set up a new marketing campaign"

Actions:
1. Fetch existing campaigns via MCP
2. Create new campaign with provided parameters

Result: Campaign created with confirmation link

(Add more examples as needed)

## Troubleshooting

### Error: [Common error message]
Cause: [Why it happens]
Solution: [How to fix]

(Add more error cases as needed)
````

Work through it in this order:

1. Fill in `name` and `description` in the frontmatter, the block between the two `---` lines.
2. Put the skill's name in the top-level heading.
3. Divide Instructions into numbered steps. Follow the sample step, which explains what happens, shows a command in a bash code block and ends with an "Expected output" line that describes success.
4. Write each entry under Examples for one common scenario, recording what the user says, the actions taken and the result.
5. Give each Troubleshooting entry a common error message as its heading, then a "Cause" line for why it happens and a "Solution" line for how to fix it.

All three sections end with a note to add more steps, examples or error cases as needed.